An organization that needs a new webhook endpoint, or a listing of the endpoints it has, works with /v1/organizations/webhooks. A POST to that path makes the endpoint, and the response type is `BetaNewOrganizationWebhookEndpoint`, with "New" in the name. A GET to it lists endpoints, and the response type is `BetaOrganizationWebhookEndpointsPage`. Anthropic's TypeScript SDK offers the pair in beta as `create` and `list` on `client.beta.organization.webhooks`.

```ts
// POST /v1/organizations/webhooks
client.beta.organization.webhooks.create({ ...params })
// GET /v1/organizations/webhooks
client.beta.organization.webhooks.list({ ...params })
```